**Q: Something's broken in my Claude Code install. On Opus 4.8, Claude no longer has TodoWrite or any of the task tools. Should I reinstall?**

A reinstall isn't the fix, because the removal was intentional. In Claude Code 2.1.233 (August 14, 2026), the todo and task-tracking tools became unavailable on Opus 4.8, Sonnet 5, Fable 5, Mythos 5 and newer models. The affected tools were TaskCreate, TaskGet, TaskUpdate, TaskList and TodoWrite.

You can bring them back with an environment variable, set before you start Claude Code:

```bash
export CLAUDE_CODE_ENABLE_TODO_TOOLS=1
```

With that value in place, the five tools return on those models.